A new hire on a sales team asks Claude about the status of a long-running project and gets back an answer full of decisions and names he does not yet follow. He reads it twice and is still lost, and he is not sure how to phrase a follow-up question.

If he uses the Unpaid Intern plugin from the Claude marketplace, he does not need to phrase one. He can type:

```
/bro
```

The plugin's listing describes `/bro` in a single line: "Re-explain the last answer like I got lost." The command acts on the most recent answer, so he runs it right after the reply that confused him, and it explains that reply again for someone who lost the thread.